**The Claude 4 release of the text editor tool**

*I remember Claude being able to undo its own file edits. When did that go away, and did anything else change with it?*

That was April 29, 2025, when Anthropic released `text_editor_20250429`, the text editor tool version for Claude 4. It dropped the `undo_edit` command and kept every other capability, so `view`, `create`, `str_replace` and `insert` remained. The same release updated the tool's name to reflect an architecture based on `str_replace`, the command that swaps an exactly matching piece of text for new text. The later `text_editor_20250728` did not bring `undo_edit` back, and you provide it to the Messages API under the name `str_replace_based_edit_tool`. For important or production code, have your application back up files before Claude edits them.